**How a `compaction` block changes the meaning of a refusal**

The `compaction` block marks an exception to refusal handling on Claude API message threads, the beta feature that keeps a conversation on the server. Ordinarily, a response with `stop_reason: "refusal"` calls for a new thread that omits or rewords the refused turn. When that response also holds a `compaction` block, the thing refused was the conversation summary, and the API saved nothing. The ordinary procedure of restarting without the refused turn is not the one to follow in that case.